Often 24 to 48 hours in automotive and aerospace: that is the contractual time for notifying a customer, a clock that usually begins once a nonconforming part has reached them (an escape). The range is given by `ncr-writeup`, a skill in Anthropic's Claude for Manufacturing plugin. It holds that letting the window lapse is worse than the defect, because the defect counts as a quality event whereas the late notice is a breach that loses a plant its approved-supplier status.